An access token can be present in the environment and still go unused. This happens to calls to Claude Platform's beta Usage and Cost Analytics API when a key is set as well, since the Anthropic SDK and the `ant` CLI choose the key over the token. To authenticate with the token, unset `ANTHROPIC_API_KEY` and keep the token in `ANTHROPIC_AUTH_TOKEN`. To authenticate with a key, set `ANTHROPIC_API_KEY` to it.